Before a client call, an account manager needs everything on one customer: the proposal file, the open tasks and the deal record. These sit in three systems that organize information differently.

Anthropic's enterprise-search plugin covers all three, provided they are connected, because its `search` skill has Claude write a separate sub-query, or per-tool search, for each. Cloud storage sub-queries use file query syntax (name contains, full text contains, modified date, file type) and consider both file names and content, so the proposal can match on its title or on its text. Project tracker sub-queries map to task text search and to assignee, date and project filters. CRM sub-queries use the available CRM query tools and search across Account, Contact, Opportunity and other relevant objects, which is where the customer's deal record would be looked for.